Nadia maintains an internal toolkit for a logistics company and wants her Claude Code plugin to reach an outside service. Before writing any configuration, she needs to know which kinds of connection are available to her.

The mcp-integration skill, part of the plugin-dev plugin in the GitHub repository anthropics/claude-plugins-official, lists four server types for the Model Context Protocol (MCP), the protocol that exposes an external service's capabilities as tools in Claude Code. The four are stdio, SSE (Server-Sent Events), HTTP and ws (WebSocket).

This choice comes first because it shapes the rest of the configuration. Choosing the type is step one of the skill's implementation workflow. For stdio, a server process is started when the plugin loads, while for SSE, HTTP and ws a connection is established. Each entry then needs its type-specific field, either `command` or `url`.